A consultant attaches a client's budget workbook in Chat in Claude Desktop on third-party (3P) and has Claude run code on it. Because the code runs in a virtual machine on her laptop, she assumes that the workbook's contents stay there.

That assumption is wrong. Advanced file analysis, the feature that runs code against attachments, executes in an isolated local sandbox, but file content leaves the device by the same routes as the rest of the conversation. Chat conversations run against the organization's configured inference provider, and what Claude reads becomes part of the conversation, which goes to that provider.

Local storage applies to the history: conversation history is stored on the user's device, nothing is synced to a server, and no server-side index of past conversations exists.